A résumé-screening app gets structured fields back from Claude in two ways: one module passes a hand-written dictionary describing the reply's shape, and another passes a model class to a helper method. Both use an argument named `output_format`, so during the move to the `anthropic` Python SDK 1.x the developer is tempted to run a single find-and-replace.

That would be wrong, because what the argument holds decides the edit. A raw dict moves under `output_config` everywhere, including on helper methods. A model class passed to a helper stays unchanged. Below, `...` stands for the existing dict contents and `Candidate` is the app's model class:

```python
# raw dict, 0.x
output_format={...}
# raw dict, 1.x
output_config={"format": {...}}

# helper with a model class: unchanged on 1.x
output_format=Candidate
```

A final search for `output_format` should therefore turn up only helper calls that pass a class.